**Preventing sign-in lockouts when removing Claude's SSO connection**

People can be blocked from signing in, until the change takes effect, if a Claude or Claude Console organization's single sign-on (SSO) connection is deleted while SSO is still required. An administrator migrating to a new identity provider avoids this by checking two settings before the deletion and switching off whichever is on. Those two settings are "Require SSO for Claude" and "Require SSO for Console".